**Questions and answers about Tasklet**

*Where did Tasklet come from?*
It grew out of Shortwave, the AI-powered email client that the same team started building in 2022. Shortwave's users repeatedly asked for AI that ran automatically, so that inbox activity could update HubSpot, edit Notion or send a Slack message with no chat window involved.

*Why did it become a separate product?*
The team realized that an agent triggered by inbox events could be triggered by anything, including webhooks, schedules, RSS feeds and form submissions. Once it ran unattended in the cloud, it didn't have to sit inside an email client at all.

*Which models did Tasklet use?*
According to Anthropic's case study, every LLM call in the product went to a Claude model at that time. Claude Sonnet 4.6 served users with standard business workflows. Those facing complex, multi-step reasoning could move up to Claude Opus 4.6 with extended thinking.

*What is Instant Apps?*
Instant Apps is a Tasklet feature, recently launched when the case study appeared, that lets agents generate live, interactive web applications on the fly. A user can ask for a marketing dashboard and have it built in minutes, wired directly to real accounts.

*What does Instant Apps depend on?*
The feature uses Claude's code generation to produce functional UI in place of static output, which CEO Andrew Lee said earlier models could not support. He saw Claude's latest models pulling furthest ahead in two areas: Instant Apps and computer use, in which Claude navigates a web interface through a browser when no API exists.